**`group_by[]` across the two analytics endpoints**

`group_by[]` accepts up to five dimensions in Claude Platform's beta Usage and Cost Analytics API, and every dimension valid on `GET /v1/organizations/analytics/usage` is equally valid on `GET /v1/organizations/analytics/cost`. Filters and time buckets carry over in the same way. The difference runs in one direction: the cost endpoint alone offers `cost_type` and `token_type`. Neither counts toward the limit of five, so a cost request can list five regular dimensions and still add both.